A design that legally cannot ship can still finish first in a weighted ranking. This happens when an option that broke a hard requirement stays in the scored comparison and does well enough on everything else to overcome that failure in its weighted total. Anyone skimming the results would take it for the winner. The decision-memo reference of the trade-study-report skill, in the Claude for Manufacturing plugin, describes this folding of disqualified options into the ranking as both common and dangerous.